On match days, a fantasy football advisor lets Claude look up injuries online and answer at higher speed; during quiet moments in the same chat it turns both off. Every flip is followed by a costlier request.

In Claude prompt caching, the stored prefix has three levels: `tools`, then `system`, then `messages`. Three kinds of switch invalidate the system and messages caches while the tools cache stays valid:

- Enabling or disabling web search, which modifies the system prompt
- Enabling or disabling citations, which also modifies the system prompt
- Switching between `speed: "fast"` and standard speed

After any of these, the advisor's tool definitions can still be read from the cache, but its instructions and chat history cannot. Choosing the search, citations and speed settings when a conversation begins, then holding them steady, keeps these switches from invalidating the cache.